Priya maintains an MCP server that wraps her company's build pipeline, and a search turns up a Model Context Protocol proposal describing exactly the call-now, fetch-later behaviour she wants for long jobs. Before copying its messages, she should check what kind of document she is holding. SEP-1686 (Tasks), created 2025-10-20, is a Standards Track proposal with Final status, kept as a historical record of the experimental tasks feature shipped in the `2025-11-25` specification. Protocol changes made after it was finalized do not appear in it. The draft MCP specification takes tasks out of the core protocol and places them in the `io.modelcontextprotocol/tasks` extension, defined by SEP-2663. Priya can read SEP-1686 to understand the design as accepted, and she should take authoritative requirements from the current specification and its changelog.